To keep its setup uniform, an architecture studio wants every Claude deployment behind its design-brief drafter to run in the same place, and the lead developer asks which place gives up no models. Claude in Microsoft Foundry has two hosting options, Hosted on Azure and Hosted on Anthropic, named for the infrastructure where inference runs.

Hosted on Anthropic covers the whole Foundry lineup: any model that Azure can host is offered there too. The opposite does not hold, because only eight models come in both options:

- `claude-opus-5-5`, `claude-opus-5`, `claude-opus-4-8`
- `claude-sonnet-5-6`, `claude-sonnet-5-5`, `claude-sonnet-5`
- `claude-haiku-5-5`, `claude-haiku-4-5`

Standardizing on Azure hosting limits the studio to these eight. For them, **Default settings** in the new Foundry portal selects Hosted on Azure, so choosing Anthropic hosting means opening **Custom settings** and picking it under **Model version**.